The host `api.appscreens.com` is reached by a connector called Appscreens, which comes with the AppScreens plugin for Claude. Six skills sit beside that connector. Four have names beginning with "screenshot": `screenshot-ab-test`, `screenshot-audit`, `screenshot-inspiration` and `screenshot-reference-match`. The remaining two are `app-release-prep`, for App Store or Google Play releases, and `appscreens`, which shares the plugin's name and produces editable store screenshots.